**Q: Could someone show a minimal curl call for the Claude Enterprise Plugins API? I want to poke at it before picking a client library.**

Two headers are needed on every direct HTTP request: `x-api-key`, holding your Enterprise Admin API key, and `anthropic-version: 2026-10-21`.

```bash
curl https://api.anthropic.com/v1/organizations/plugins \
  -H "x-api-key: $ANTHROPIC_API_KEY" \
  -H "anthropic-version: 2026-10-21"
```

This `GET` lists plugins and has no body, so it needs nothing else. When a request does send a JSON body, add `content-type: application/json` as a third header.

If you later move to one of Anthropic's SDKs or the `ant` CLI, drop the manual `anthropic-version` line, because those tools send that header for you.